Users of a museum's cataloging connector report that Claude sometimes says it doesn't know whether their scan was saved. The developer finds that the server's final step takes about 90 seconds on large images.

Claude's file transfers, based on the experimental MCP File Uploads and Downloads extension (`io.modelcontextprotocol/files`), call the tool twice. The second call comes after Anthropic's servers send the bytes, and in it the MCP server checks the file, copies it out of staging, runs the tool and returns the result. The server should respond to that call well within 60 seconds. If Claude doesn't receive the response in 60 seconds, it can tell the user that it doesn't know whether the tool ran.

The developer measures each step of the second call and trims the slow image processing until the reply comes well under the limit. Breaking changes to the extension are expected.